Work that waits in line without depending on the work ahead of it appears at several scales in a Claude API system, and what caps the speedup differs by scale. For a whole job's independent tasks, the cap is rate limits. For subtasks given to subagents, the price is possibly higher cost, since each one reads a context of its own and requests sent together share no cache. For tool calls, only independent read-only ones qualify, leaving out near-instant tools and those with side effects or an order. All three are forms of concurrency.